A developer at a moving company is drafting a proposal for a packing-estimate assistant on Claude. The company already operates its own cloud buckets and would like to use one, and the template asks for the feature's maturity and governing terms.

The feature is customer-owned storage, part of Enterprise Frontier Safeguards (EFS). It works with buckets in Amazon S3 or Google Cloud Storage.

For maturity, the accurate entry is beta. For terms, EFS is available under the organization's agreement with Anthropic. Examples of such an agreement are the Internal use only terms, the Commercial Terms of Service (https://www.anthropic.com/legal/commercial-terms), and the Service Specific Terms (https://www.anthropic.com/legal/service-specific-terms). The proposal should state the beta label plainly and cite the agreement that the company has with Anthropic.